A recruiting scheduler's instructions, skills and tool descriptions were written for older Claude models and have never been revisited. Its developer wants replies from the Claude API to start sooner and suspects leftover wording. A prompt audit fits, and the `claude-api` skill provides one as its `prompt-audit` subcommand. It serves as a way of trimming input written for older models, which matters because each uncached input token adds to time to first token.

The audit does not always shrink the prompt. If the calendar-lookup tool has only a vague one-line description, `prompt-audit` can lengthen it. The developer should therefore time the audit's diff like any other latency change and check scheduling quality on an eval. Since the edits touch `system` or `tools`, they belong between conversations, where they will not restart an ongoing conversation's prompt cache.